`.with_streaming_response` is unaffected by the response-class change in the `anthropic` Python SDK 1.x. In 0.x it already returned `APIResponse` on sync clients and `AsyncAPIResponse` on async clients, so code written against it needs no edits during the upgrade. The accessor that changes is `.with_raw_response`, which returned `LegacyAPIResponse` in 0.x and adopts those same two classes in 1.x.